ZoomInfo's connector for Claude includes six tools for research and recommendations among the 21 on its Claude marketplace listing. The first three listed are `account_research`, `contact_research` and `conversation_intelligence`. They are followed by `get_recommended_contacts`, `find_similar_contacts` and `find_similar_companies`. ZoomInfo describes the connector as offering deep account and contact research, lookalikes of best customers and ML-ranked contact recommendations.